**Decision guide: which MCP tunnel path fits your private MCP server**

An MCP tunnel gives Claude access to a private Model Context Protocol (MCP) server. These questions settle which setup applies.

**Where will the server be used?** If your organization's members will use it from claude.ai, choose an MCP tunnel in Claude Enterprise, which lets the server be added as a custom connector. If the caller is the Messages API or Claude Managed Agents, set up an MCP tunnel on Claude Platform. Needing both means setting up both, because the two tunnels are separate.

**Do you already have a tunnel in claude.ai?** Open its page. A **Beta** badge, **Beta token**, or the absence of a **Connect tokens** section marks it as a research preview tunnel. In that case, start with the guidance on upgrading from research preview. Your organization already sees the Tunnels page, yet it has to request access from its Anthropic account team before upgrading.

**Where will the Claude Enterprise tunnel stack run?** The stack is a few containers in your network. Use Helm on Kubernetes, or Docker Compose on a Linux host.

**Is the MCP server ready to sit behind a Claude Enterprise tunnel?** Look at authentication first: the tunnel does not authenticate callers, so the server should require OAuth. Then look at tool duration. A call can be interrupted, so any long-running tool should be built so that repeating it does no harm.